A program that only wants the final answer from a tool conversation can make one call on the beta tool runner in the Claude API's Go SDK, and that call is `RunToCompletion()`. Here `runner` is a runner created with `client.Beta.Messages.NewToolRunner`:

```go
message, err := runner.RunToCompletion(context.Background())
if err != nil {
    log.Fatal(err)
}
```

To process every message along the way, iterate with `All()` instead. To take the conversation one step at a time, use `NextMessage()`.